Lindiwe maintains a billing service with strict approval rules in its own repository. She believes only people with access to that repository can weaken them, and she is about to say so in a team review.

That overlooks the organization level of Claude Approvals, the feature that checks GitHub pull requests against a policy file. Two groups can act from outside her repository: anyone who can create a `claude-config` repository in the GitHub organization, and anyone who can push to the default branch of the organization's config repository. Either group can set the organization's Approvals rules or bypass her repository's rules with `nested: bypass`.

Before enforcing her policy, Lindiwe asks the GitHub organization's administrators who may create a repository named `claude-config` and who may push to the config repository's default branch. Those accounts go on her list of people who can loosen the billing service's requirements.